**What should the database connection strings for self-hosted Claude Managed Agents include so that a fake host can't grab our password? We're prepping the 0.20.0 upgrade.**

Every connection string that authenticates with a password should carry one of two parameters:

* `sslmode=verify-full`
* `require_auth=scram-sha-256`

Without either one, an impostor host can collect the database password. The second option has a condition: it works only when your database supports SCRAM authentication, and any connection pooler you use has to support it as well. If either lacks that support, choose `sslmode=verify-full`.

On Docker Compose, the stack's own connection string can stay as it is. Check all the others that use a password.